**We pull per-person Claude usage into a spreadsheet every week. What do I need to rename before upgrading our Claude Enterprise Analytics API job to version 2026-10-21?**

Two fields change in the Claude Enterprise Analytics API under Claude API version `2026-10-21`.

First, the per-user usage report and the per-user cost report no longer have `actor.email`. Read the address from `actor.email_address`. Both reports are affected, so update any step that matches usage rows to cost rows by email.

Second, the activity summaries response no longer has `summaries`. Its replacement is `data`, so a loop over `summaries` has to iterate over `data`. Make both edits together with the switch to `anthropic-version: 2026-10-21`.